**Customer is already approved by Anthropic. What's left for me to wire up?**

*New to this. A client says their Anthropic organization got into a program and they want it to work inside our app, which calls Claude for them.*

The work is split between you and the client. Your part is to create an enrollment link for their user profile, the record whose ID you send on requests made for that client, and hand the link over. Their part happens in the Verification Portal, the site where organizations apply to Anthropic programs: they link that user profile to their own Anthropic organization.

Some cloud platforms add one more job. If you send user profile IDs to Amazon Bedrock or Claude Models on Google Cloud (Google managed), you must link your cloud accounts as well.